**Timeline: one weather outage seen from C#, Java and PHP**

A travel company runs three assistants on Anthropic's SDK tool runner (beta), which executes Claude's tool calls. All three depend on one weather service, and the service goes down.

**Moment 1: Claude calls the tool.** In the C# assistant, the `Run` delegate of a `BetaRunnableTool` reads the argument and forwards its cancellation token to the external call:

```csharp
Run = async (toolUse, cancellationToken) =>
{
    try
    {
        return await CallExternalWeatherService(
            toolUse.Input["location"].GetString()!,
            cancellationToken
        );
    }
    catch (HttpRequestException ex)
    {
        // Log the failure here.
        throw new BetaToolError($"Weather service unavailable: {ex.Message}");
    }
},
```

**Moment 2: the request fails.** The C# tool catches `HttpRequestException`, logs it, and throws `BetaToolError`. The Java tool has no `catch`, so its exception leaves the function. The PHP tool's `run` closure throws as well.

**Moment 3: the runner builds a result.** C# sends the "Weather service unavailable" text as the message Claude sees. The Java runner catches the exception and automatically converts it into a tool result with `is_error: true`. The PHP runner likewise catches its exception and sends it to Claude flagged with `is_error: true`.

**Moment 4: the teams look for a place to intervene.** Java does not currently support intercepting the error before it is sent, so that team catches the exception within the function and returns its own content. PHP does not currently expose tool results before they are appended, so that team adopts the manual `pushMessages()` pattern to inspect or replace the error content.

Outside Python, no SDK logs a failed tool, so both teams also add logging inside their tool functions.